**Update Bundle and running sessions**

Update Bundle, a beta Claude Tag endpoint of the Claude API, can replace a Bundle's `instructions`, which is text added to the instructions of every session that can use the Bundle. The new text reaches only sessions that start after the change. A session that is already running keeps the instructions it started with. Bundles are named sets of access that Claude can use in a Slack channel or workspace.